**If Anthropic adds a field or a new event type to Access Transparency, will my stored leaf hashes go stale?**

No. In the transparency log (beta, read through Claude's Compliance API), existing leaves never re-hash. New fields, new event types, and changes to the rules all ship under a new version byte, the first byte of a leaf entry, so a hash you computed for an earlier leaf stays valid.

A verifier that reads leaf entries directly, for instance from an entry bundle at `GET /v1/compliance/transparency_log/tile/entries/{index}`, has two rejection duties. It rejects an entry whose version byte it does not know. It also rejects a leaf whose `type` is anything other than the two Access Transparency types, `anthropic_access` and `cmek_preserve`.